Two markers inside one browser use batch action spend half of a Claude API request's breakpoint allowance and produce only a single breakpoint, located at the batch's end. The same holds for computer use batch actions. A request may have four prompt caching breakpoints, and every `cache_control` marker on a member `tool_use` or `tool_result` block counts toward them even when it collapses into another. One marker per turn, at most, avoids the waste.